The process-letter skill, found in the Investment Banking plugin of Anthropic's anthropics/financial-services repository, specifies the header for an initial process letter or for indication of interest (IOI) instructions in a sell-side M&A process. That header shows the date and the deal code name, along with the marking "Confidential". The letter is addressed to the prospective buyer.